`store.control_database_url`, `store.listen_database_url`, and `store.migrate_database_url` are extra PostgreSQL connection strings on a self-hosted Claude Managed Agents server with `store.backend: postgres`. Each defaults to the value of `store.database_url`, the main connection string. The control string serves the server's own upkeep connections, such as its heartbeat. The listen string serves the one connection on which the server listens for notifications, and the migrate string is used by the server's `migrate` command. A connection pooler in transaction mode can't carry the listen connection or the migrate connection.